**Memo to the engineers joining us from the acquired team**

Welcome. Your group brought its own Claude organization, and several of you have asked whether your API keys can be used in our agents' scripts. Those agents run on Claude Managed Agents (beta) in cloud sandboxes with `limited` networking, and the Claude API restricts some calls from such sandboxes.

Common ownership does not merge our organizations in the API's view. The *session's organization* is the one that runs the session, with all of its workspaces. Every other Claude organization counts as *another organization*, and that includes yours, even though the company now owns both.

Here is what this means in practice. Suppose a script in one of our limited sandboxes calls the Messages API with a valid key from your organization. The call fails with a 403 error and this text:

```text
Access restricted by network policy. Contact IT Administrator.
```

The API accepts that call before December 14, 2026, so a script may appear healthy for now. Please move it before that date anyway.

We ask three things of you:

1. Do not swap your key for an API key or access token from our organization, the one that runs the session. That substitution is not an acceptable way around the restrictions.
2. Find the affected calls in sandbox code and move them out of the sandbox.
3. When a call cannot move, tell us, and we will check whether we can trust the organization that owns its credential. API keys and access tokens from trusted organizations are not classed as another organization's. Trust has one exception: it does not apply when a call triggers a Claude Code routine.